**Custom tool call came in with `evaluated_permission: "allow"`. Confirm first?**

*Claude Managed Agents, TypeScript. Do I still owe a confirmation before executing?*

No confirmation is needed. On an `agent.custom_tool_use` event marked `allow`, run the tool right away using `event.name` and `event.input`, then report the output in a `user.custom_tool_result` event whose `custom_tool_use_id` is `event.id`. In the snippet, `callTool` is a function you write that executes the named tool and returns text:

```typescript
if (event.type === "agent.custom_tool_use" && event.evaluated_permission === "allow") {
  await client.beta.sessions.events.send(session.id, {
    events: [
      {
        type: "user.custom_tool_result",
        custom_tool_use_id: event.id,
        content: [{ type: "text", text: await callTool(event.name, event.input) }],
      },
    ],
  });
}
```

The confirmation step belongs to calls whose permission is `ask`.